A translation agency's job runner sends a different JSON layout for each client's glossary format. It treats any failed HTTP call as fatal and emails the on-call engineer. Since testing began on Claude Sonnet 5.6, those emails occasionally report status 429 or 529 on requests that look perfectly valid.

These requests use structured outputs, where the call includes a JSON schema that the reply must follow. The Claude API compiles that output schema, and it can return a 429 or a 529 error while doing so. For Claude Sonnet 5.6, the right reaction to these two statuses is to retry, so the runner should resend the request before it alerts anyone.

The same migration includes a dependency update. Code that moves structured outputs or strict tool use to Claude Sonnet 5.6 should upgrade to the latest version of its SDK.